The `thinking` text of a thinking block does not determine how many tokens the block counts for on the Claude API. A block that is kept in the context counts at the length of the full thinking, and this holds even if the text is empty. In one example on Claude Opus 5.5, the first request used 64 input tokens and 505 output tokens, of which 163 were hidden thinking. The follow-up request then showed 583 input tokens.